**Claude Code artifacts are read-only dashboards, right? They can't change anything in my tools?**

They can. A Claude Code artifact, which is a live page published to claude.ai, can offer controls that invoke MCP connector tools with side effects, such as posting a message or updating an issue.

The action goes through the account of whoever selects the control. If you publish a page with a button that updates an issue and a colleague selects it, the update is made through your colleague's account. claude.ai asks each viewer for permission before the page's first connector call.

This relies on connector calls from artifacts, which require Claude Code v2.1.209 or later and a Pro, Max, Ultra, Team, or Enterprise plan. The connector has to come from a claude.ai account, because a published page can't call local MCP servers.